A marketing team is buying an analytics subscription mainly for one reporting feature, and its manager asks what happens if the vendor drops that feature next year. The saas-msa-review skill, in the commercial-legal plugin of Anthropic's claude-for-legal repository, covers this under service changes and deprecation. It notes that SaaS vendors change their product, which is usually fine, but "Sometimes they deprecate the thing you bought."

Three elements are checked against the team's CLAUDE.md playbook. For material adverse changes, the contract may give a right to terminate on material degradation, give notice only, or leave the vendor unrestricted. The deprecation notice period matters for features the team relies on, such as this reporting feature. Feature parity on replacement asks whether a successor feature sits in the same price tier or a higher tier.